**Q: Anthropic API key or Google credentials for creating a telemetry destination on Google Cloud (Anthropic managed)?**

Google credentials. On Google Cloud (Anthropic managed), the request that registers an OpenTelemetry destination authenticates with a Google access token instead of an Anthropic API key. The token goes in the `Authorization` header as a Bearer token, and `gcloud auth application-default print-access-token` prints it:

```bash
curl https://claude.googleapis.com/v1/projects/$ANTHROPIC_GOOGLE_CLOUD_PROJECT/locations/global/claudeOrganization/invoke/v1/organizations/telemetry_destinations \
    -H 'Content-Type: application/json' \
    -H 'anthropic-version: 2026-10-21' \
    -H "Authorization: Bearer $(gcloud auth application-default print-access-token)" \
    -d '{
          "endpoint_url": "https://gateway.example.com",
          "workspaces": {
            "type": "all"
          }
        }'
```

The header has the same shape as on `api.anthropic.com`, where the value is `$ANTHROPIC_API_KEY`. Here, the shell runs the `gcloud` command through `$(...)` and inserts its output, so keep the double quotes around that header.